**Conversations left out of Claude's monthly recap**

A café owner remembers a busy month with Claude. She drafted a few messages in incognito chats, went over spending using her linked accounts in Personal Finance, and asked about her running through a health integration. Her summary of the month seems to reflect none of it, and she wants to know why.

That summary is Claude's monthly recap, which shows how a person works with Claude each month. Anthropic's Claude changelog says some conversations are left out of it. These include incognito chats, conversations that used a health integration, and conversations that used the user's linked accounts in Personal Finance.

All three of her remembered activities match those exclusions, so their absence is expected. Anthropic introduces the list with the word "including", so it may not name every kind of conversation that the recap omits.